Anthropic's case study of Bluenote, which builds Claude-powered AI agents for life sciences, ends with an argument about researchers' time. It states: "Every hour saved from administrative tasks is an hour that scientists can dedicate to innovation." The case study then describes a vision of the future in which AI augments human expertise, so that medical breakthroughs happen faster and reach those who need them most. It also says that the collaboration represents hope for patients waiting for life-saving treatments.